**Postmortem exercise: the green checkmark that meant nothing**

Consider a hypothetical team that processes hundreds of documents with a dynamic workflow in Claude Managed Agents (beta). Its dashboard marked a batch "Succeeded" although the agent's final reply listed unprocessed files. Four rules in the dashboard contributed.

*Rule 1: `completed` turns the batch green.* On `workflow_run.status_ended`, `result.type: "completed"` says only that the workflow finished. It is no sign that the work passed.

*Rule 2: anything without an error is also green.* A `stopped` result has no `result.error` either, since only an `error` result (the run couldn't finish) includes one and the event has no top-level `error` field. `stopped` means the agent stopped the run or the session was archived, and the event doesn't tell these apart.

*Rule 3: each `workflow_run.phase_ended` ticks the next row.* Phase events report which phase is open, not whether its work finished. Position is also the wrong key. Phases currently run one at a time, in list order, at most once each, but the API doesn't promise that. A completed run can have listed phases that never started, with nothing sent for them. The fix pairs each end with its start by `phase_started_id`, keys phases by `id` because names can repeat, and accepts an empty `phases` list, several open phases and started phases missing from the list.

*Rule 4: the summary panel fills from `agent.thread_message_received`.* The panel stayed blank because a run's end never produces that event. The server sends the agent an ending notice off the stream after `workflow_run.status_ended`, and the agent takes a turn on it. The revised panel shows that turn's output, and the badge now reads "Finished".